A developer who suspects that a memory store failed to mount or stopped syncing will find no report of it in the session. This holds for Claude Managed Agents sessions in self-hosted environments, where your own worker process executes tools and copies memory stores into the sandbox. Both kinds of failure, the mount and the background sync, are logged instead of being sent to the session. The place to look is the log of the `EnvironmentWorker`, the SDK worker available in Python, TypeScript and Go.